Tokens for a Claude Enterprise MCP (Model Context Protocol) tunnel stay valid when the person who created or deployed them leaves. Replace any connect token that the person handled; the tunnel client uses this token to connect to Anthropic. For a setup token, which adds a certificate authority (CA) to the tunnel, have an Owner (Owner or Primary Owner role) revoke it, and then check the tunnel's CAs.